**"Auto mode switched to its built-in safety check for this session"**

**Auto mode switched to its built-in safety check for this session** is a message that users of Claude Desktop on third-party (3P) with an LLM gateway can see. It concerns the Auto mode safety check, which reviews Claude's actions and blocks those it judges risky. The user can keep working after the message appears. Where Code shows these words on a card, the turn waits until the user selects **Continue**.